**Q: How does Capitec's tech leadership sum up what Claude has changed for its engineers?**

Andrew Baker, Group CIO at the South African bank Capitec, describes it as reaching work that was once out of range. In Anthropic's customer story he said: "The stuff that we get to now, we couldn't have dreamt of getting to." The story places that remark after several examples. Capitec's internet banking, rebuilt with Claude Code, went to production in November 2026. The bank is investing heavily in agentic testing, where Claude has already found faults no human tester would have tried. Small faults the team would once have left alone also get investigated now.